A platform engineer named Tomás has a launch date on Friday for an internal support agent built on Claude Managed Agents. His plan for Thursday was to open Anthropic's security guide in one window and his agent's configuration in another, then check each line by hand.

Claude Code offers a shorter route for this moment, the stretch before an agent goes to production. Running `/claude-api managed-agents-secure` compares the agent's settings with Anthropic's published security guide and delivers that check in one command. Anthropic describes it as the alternative to reading the guide line by line against the configuration. Tomás runs it in Claude Code before the release rather than working through the guide by hand.

```
/claude-api managed-agents-secure
```